If your application has to stay on a Haiku model and you want tool calls made from code instead of one model round trip at a time, there is a single option. It holds whether you send Messages API requests through Microsoft Foundry (hosted on Anthropic), Claude Models on Google Cloud (Anthropic managed), Claude Platform on AWS, or the Claude API. The feature you need is programmatic tool calling, and the one Haiku model listed as supporting it is Claude Haiku 5.5.